**From a filled vault to a session that has it**

A developer using Claude Managed Agents (beta) has called `POST /v1/vaults` to make a vault and `POST /v1/vaults/{vault_id}/credentials` to put a secret in it. One step remains: attaching the vault, which holds credentials that Anthropic manages on the developer's behalf, to the session that should have it. The parameter that makes this attachment is `vault_ids`.